`memory_versions.redact` is meant for leaked secrets, PII, and user-deletion requests in Claude Managed Agents memory stores (public beta). It removes the content from a memory version, a historical snapshot of a stored text file. The Python SDK form is:

```python
client.beta.memory_stores.memory_versions.redact(version_id, memory_store_id=store.id)
```

Over raw HTTP, with the `agent-memory-2026-07-22` beta header that the SDK otherwise sets automatically, the endpoint is:

```
POST /v1/memory_stores/{memory_store_id}/memory_versions/{version_id}/redact
```